Questions about doing authorization correctly were among the most common in the MCP community, so a further registration path threatened to make the flow more complicated and fractured. The proposed counterweight was a simpler job for the developers of authorization servers and resource servers: a clearer basis for trusting redirect URIs and reduced operational overhead. The authors added that the change should not be adopted unless it was clearly the better option. This trade-off appears in SEP-991 (Model Context Protocol, created 2025-07-07), which added OAuth Client ID Metadata Documents, where a client's HTTPS URL is its identifier.